A ski-resort trip advisor recovers from lost conversations by resending its whole saved history from the very first greeting. Now that long chats restart from a summary, that recovery code points at the wrong starting place.

The advisor uses message threads, append-only conversations on the Claude Messages API, with threshold compaction (beta headers `message-threads-2026-08-12` and `compact-2026-01-12`). Once it has created a new thread from the summary, two records change. Continue requests build on the `id` of the new thread's first response. The app's own copy of the conversation now begins at the `assistant` message that contains the `compaction` block.

If a 404 error later forces a replay, it starts from that `assistant` message. Keep the `compact_20260112` edit on any request containing the block, because omitting it returns a 400 error. This applies on the Claude API, Claude Platform on AWS, and Claude in Microsoft Foundry.